Vulnerability management is one of the obligations for Constrained Offerings in the Anthropic Cyber Defender Program Requirements (version 1.0, effective November 16, 2026). The customer must maintain a documented program that covers the Constrained Offering and is consistent with industry standards. Under the penetration testing clause, ongoing findings that surface through subsequent testing or through operational reports, including bug bounties or scans, must be remediated according to that program.